# How to make a first request to the Get Cost By Dimension endpoint

The Claude API's Get Cost By Dimension endpoint, `GET /v1/organizations/analytics/cost`, reports an organization's cost over a date range, broken out by the dimensions you choose. It needs an API key with the `read:analytics` scope or an Admin API key. Organizations with HIPAA readiness enabled cannot use it and receive a 400 error.

**1. Send the beta header.** The endpoint is in beta, so every request must carry `analytics-usage-cost-2026-08-24` in `anthropic-beta`. The `anthropic-version` header is optional. Authentication is omitted from this sketch:

```http
GET /v1/organizations/analytics/cost?starting_at=2026-09-01T00:00:00Z&ending_at=2026-09-08T00:00:00Z&group_by[]=model
anthropic-beta: analytics-usage-cost-2026-08-24
```

**2. Work out how many rows to expect.** The response's `data` array holds one row for each combination of the `group_by[]` dimensions that has usage or cost in the range. The request above yields one row per model. Adding `time_bucket_width` multiplies that by time bucket, and leaving out both parameters collapses the report to a single row. Rows arrive in the order set by `order_by` and `order`. If you group by `cost_type` or `token_type`, the rows that those dimensions split out stay next to each other and are ranked as one unit.

**3. Read the money correctly.** Each row has a `cost` object. Its `amount` is the figure after discounts and before credits, and its `list_amount` is the list price before discounts. Both are strings in fractional cents (minor units), so an `amount` of `"1250.5"` means $12.505 rather than $1,250.50. The `currency` field names the currency and is currently always `"USD"`.